**The `COPY` line for Agent Proxy CA files**

In a Claude Code self-hosted runner's Dockerfile, the `COPY` line lists the CA certificate files of the self-hosted Agent Proxy (public beta), and the `RUN` step after it checks them:

```dockerfile
COPY interception-ca.crt serving-ca.crt /usr/local/share/ca-certificates/agent-proxy/
RUN cd /usr/local/share/ca-certificates/agent-proxy \
 && ! grep -q 'PRIVATE KEY' ./*.crt \
 && (for f in ./*.crt; do [ "$(grep -o -- '---BEGIN' "$f" | wc -l)" = 1 ] || exit 1; done) \
 && chmod 755 . && chmod 644 ./*.crt \
 && update-ca-certificates \
 && cat ./*.crt > /etc/ssl/agent-proxy-cas.pem \
 && chmod 644 /etc/ssl/agent-proxy-cas.pem
```

A file with a private key or with several certificates fails the build. Split a CA chain into one `.crt` file per certificate and list each. A new CA can sit beside the old one under another name, such as `serving-ca-new.crt`. Replace running runners after any CA change.